A tool that only reads claude.ai chats, files, projects and project attachments through the Compliance API can run with a single permission, while a tool that also removes them needs two. The organization must be on Claude Enterprise in either case, because no other organizations have these endpoints. For the reading tool, the Compliance Access Key needs the scope `read:compliance_user_data`. For the deleting tool, the key needs that same scope plus `delete:compliance_user_data`.